**A gradient behind message text, and a shadow**

To put a gradient or a vector drawing behind the text of a message in the Claude Desktop app's Code tab, a Claude Code mod sets `fill`. To give the message a shadow, it sets `shadow`. Both go in the `style` object of `$.theme.set`, which requires Claude Code v2.1.329 or later. Written in JavaScript for Claude's replies:

```javascript
await $.theme.set({
  style: {
    AssistantMessage: {
      fill: { gradient: { stops: ['#dbe8ff', '#c4d6f5'] } },
      shadow: { x: 0, y: 2, blur: 8, color: 'rgba(0, 0, 0, 0.15)' },
    },
  },
})
```